An advisor wondering whether to add a fund, drop one, or replace a manager in a client's alternative-investments holdings will get no such suggestion from the brief Claude prepares before a review meeting. That brief sticks to two jobs: reporting the positions held on the alternative-investments platforms and flagging what needs the advisor's attention. The limit is the "No fund recommendations" rule of alts-brief, a skill in Anthropic's Claude for Financial Advisors plugin, which leaves recommendations and advice to the advisor.